**Decision guide: which copy of a refused Claude Approvals policy file to fix**

When Claude Approvals, the GitHub pull request check that reports outstanding approvers, refuses a policy file, the check's title and summary tell you which copy is broken.

| What you see | Copy at fault | Where to fix it |
| :- | :- | :- |
| The summary names your organization's policy file | The organization's file | The config repository |
| **This change breaks a policy file** | The pull request's own copy | The same pull request |
| **Default branch policy file cannot be used**, **Default branch policy file must be version 1** or **Default branch policy file is too large** | The root policy file on the default branch | A new pull request from a branch of this repository |
| **A policy file cannot be used** | A directory's policy file on the default branch | The same way as the root file |

For **This change breaks a policy file**, the messages are under **Policy files in this change** in the check's summary. For the default-branch titles, the messages are in the summary, and **Policy files in this change** on the new pull request shows whether the corrected copy loads.

The check on that repair pull request fails, as every pull request's check does, in observe mode or enforced. Where the branch requires the check, ask someone who can bypass the branch rules to merge it.

After the fix merges, allow five minutes. Then post this comment on each open pull request whose check hasn't updated:

```text
@claude approvals rerun
```

On a pull request from a fork, read the change first and add the latest commit's full SHA.